Share, at the top of a Claude design system's page, is how its creator gives specific people access. A new design system starts out usable only by the person who created it. Selecting Share and inviting reviewers places it in each reviewer's + > Design system menu, under Shared with you. Anyone who should be able to change the design system needs to be given edit access. Design systems record a company's colors, type and components for Claude to reuse, and they are in beta on Pro, Max, Ultra, Team and Enterprise plans.